**Q: Comparing Claude Opus 5.6 and Claude Sonnet 5.6 side by side. They share a version number, so the data retention rules are identical too, right?**

No, retention is the one place where the shared list of 5.6 changes splits. Claude Opus 5.6 requires 30-day data retention. The only exception is an organization that Anthropic has authorized to use Claude Opus 5.6 with zero data retention.

Claude Sonnet 5.6 does not carry that requirement. It picks up the other changes introduced with Claude Opus 5.6, such as the history-editing check enforced for every account and the `schema_enforcement_failed` stop for structured outputs and strict tools, but 30-day retention isn't a condition of using it.